**Q: I'm using `BetaAutoResumeMiddleware` in the Anthropic Python SDK, and on one long turn the final block was missing from `content` and `parsed_output` came back as `None`. Did the SDK lose my data?**

The block is most likely in a different field. The middleware continues turns that stop early, but a turn isn't always resumed, for example once it reaches the `max_resumes` limit. If a block was cut off and the turn was not resumed, that block is in `incomplete_content`, not in `content`.

The `None` has the same cause. With `parse()` or `stream()`, `parsed_output` is `None` for an answer that is still cut off, unless a complete text block came before it. Because of that exception, a non-`None` value doesn't prove the turn finished, so look at `incomplete_content` as well.